**What the notebook "Sampling responses from Claude beyond the max tokens limit" demonstrates**

"Sampling responses from Claude beyond the max tokens limit" is a Claude Cookbook notebook published on May 8, 2024. It shows how to obtain a response longer than the `max_tokens` limit of a single request by using an assistant-message prefill: the content of Claude's previous message is sent back as the final assistant message of a new request. The technique has a model restriction. Assistant prefill is only accepted on the legacy Claude Haiku 4.5, which is why the notebook uses `claude-haiku-4-5`.